Quality testing on a résumé-feedback tool is only half done, so its lead keeps postponing the request to go public. She fears that her six testers will be cut off while Anthropic looks at the app, and that she won't be able to swap in new ones.

She can submit now. Once a Linked billing app (Claude Platform OAuth, in beta) is submitted, its status reads **In review**. Throughout the review, and also after a **Not approved** result, test users, the people named on the app's **Test users** list, keep their connections, and she can still add and remove them. Removing one ends every connection that person approved. When the review ends, the app's page in the Claude Console displays the result, and Anthropic usually emails it to the person who published the app.